# Worked example: sending file bytes to an Inference hooks server with a small body limit

A Claude Enterprise team runs an AI security server that returns verdicts for Inference hooks. Its file rules need each file's bytes, but it doesn't accept request bodies up to 64 MiB. File checks are in beta, and the server already has rules for file frames, the verdict requests that describe uploads.

1. **Lower the size limit.** Under **Check files**, the Owner sets **Largest file size (MB)** to 10 so that frames fit. The field takes whole numbers from 1 to 30, with 30 as default and ceiling. Since 1 MB is 1,048,576 bytes, the limit is 10,485,760 bytes.
2. **Decide on larger files.** **Files over the limit** stays at **Block (default)**, which refuses a covered oversized file except in shadow mode or outside the rollout percentage. **Allow with no check** would let a member skip inspection by padding a file.
3. **Keep time for the transfer.** **File verdict timeout (ms)** remains at its 10,000ms default, the maximum of a range starting at 1. Sending the frame counts against it, and a slower verdict counts as an unreachable server.
4. **Send the bytes.** With **Check files** on, the Owner enables **Send file content**. Frames now carry the whole file where the upload route can send it, which can include parts the app doesn't show.
5. **Verify.** About a minute after enforcing, the Owner uploads a file that the rules deny in a claude.ai chat, avoiding plain text and code files because they might get no file check. The file should be refused, with the deny in the server's records. Otherwise the places to look are **Recent errors**, the rules, **Enforce verdicts**, **Mode**, **Requests inspected (%)** and **Who is inspected**.